Hannah maintains an old billing service with tangled dependencies. She is willing to let an AI agent work on it, but she wants to see its intended approach first, the same way she would ask a new hire to talk through a fix before touching anything.

Plan mode in Claude Code addresses her concern. According to Anthropic's webinar "Claude Code: Foundations", plan mode lets a user review the strategy before Claude Code executes it. The order is what matters to Hannah: the review comes first and the execution comes after. The webinar teaches plan mode as part of handing Claude Code its first task, together with installing the CLI, pointing it at a real repo, and running the agentic loop (read, plan, act, observe) on a live bug.